**Q: My practice answers from the claude-for-legal law-student plugin have a lot of VERIFY tags. I take it that's by design and not a sign something broke?**

That's right. The bar-prep-questions skill in Anthropic's law-student plugin applies its confidence rule to every MBE answer explanation, the MBE being the Multistate Bar Examination, the multiple-choice portion of the traditional UBE. If the rule behind the correct answer (the "why C is correct" part) isn't one Claude is confident on, the skill tells it to add this flag:

```
[VERIFY: rule — confirm against your prep course outline]
```

The instruction about how often to apply it is two words long: "Use liberally." A tagged rule should be checked against your prep course outline.